# Sequence of the ai-governance-legal cold-start interview, from connector check to practice sizing

The cold-start interview is the setup skill of the ai-governance-legal plugin in Anthropic's claude-for-legal repository. The stretch from the end of Part 0 into Part 1 runs in this order.

**Step 1: Connectors.** The skill looks for Slack, scheduled-tasks and document storage (Google Drive, SharePoint or Box). The user needs none of them, since file access is enough for core features and anything dependent on an absent connector reverts to a manual step.

**Step 2: Config.** Claude is instructed to add `## Who's using this` and `## Available integrations` to the plugin config and to merge the work-product-header logic into `## Outputs`. A connector added afterwards is picked up by re-running `/ai-governance-legal:cold-start-interview --check-integrations`.

**Step 3: The company.** Part 1, "Builder, deployer, or both?", is budgeted at 3-4 minutes and opens by asking what the company does, because playbooks for a SaaS vendor, a hardware distributor and a services firm differ completely. A link to the website, "about" page, Wikipedia article or latest 10-K will do, as will one sentence on what is sold, to whom and how (direct sales, channel, marketplace, subscription).

**Step 4: Inventory.** The skill offers to record 1-3 AI systems using the Add flow and classification walk-through from the ai-inventory skill, saving to `~/.claude/plugins/config/claude-for-legal/ai-governance-legal/ai-systems.yaml`. Others can follow through `/ai-governance-legal:ai-inventory add`. A refusal, or no EU footprint, is noted in the config and the interview continues.

**Step 5: Sizing.** Either way, the interview asks about the type of AI in use, who experiences it, whether models are trained or fine-tuned or only consumed, model or system card practice, who owns vendor AI relationships, and AI's part in decisions affecting employees or customers.